**Claude button elements: `<a>` by default, `<button>` for forms**

The Claude button, used for sign-in and Linked billing in the Claude Platform OAuth beta, is normally a link whose `href` is a back-end route:

```html
<a class="claude-button" href="/auth/claude">
  <!-- Claude logo <svg> -->
  Sign in with Claude
</a>
```

A route that needs a form submission, such as a `POST`, calls for `<button type="submit" class="claude-button">` inside a form instead. The route becomes the form's action, while the logo, words and styles stay the same. Where the site's Content Security Policy has a `form-action` directive, it must list `https://auth.claude.com`.